**An idle session may have refused rather than finished**

When an agent on Claude Managed Agents (beta) has nothing more to do, its session emits `session.status_idle`. A client that reads this as success every time will miscount refused turns, so add refusal handling before moving the agent to a new model. Some refusals carry no details and can pass for a normal end of turn. The signal to test for is the type `refusal` on either of two fields, `stop_details` or `stop_reason`. Java and PHP name them `stopDetails` and `stopReason`, while C# and Go use `StopDetails` and `StopReason`.